**Q: We bill Claude API calls through our operator service account, so the OAuth tokens from the Linked billing exchange sit unused. Can we drop them and fetch them later if needed?**

Keep them. You're right that in Linked billing (Claude Platform OAuth, beta), requests billed as your operator service account work without the customer's OAuth tokens. However, the code exchange returns those tokens a single time. If you asked for a refresh token with `offline_access` and discard it, the only way to get it again is to unlink the customer and have them link once more.

The tokens matter when you use a separate credential for each customer, which requires them. Save `access_token` and `refresh_token` as secrets when the exchange responds.